**Did Claude Code change my Shift+Enter binding?**

The wording on screen tells you whether Claude Code modified the terminal's keybindings. A line such as `VSCode terminal Shift+Enter key binding already configured` means that nothing was changed, since bindings that already exist are kept as they are. A line such as `Installed VSCode terminal Shift+Enter key binding` is the first-run confirmation that the newline binding was written. Both messages come from the `/terminal-setup` command.